Anthropic's commerce blueprints, reference shopping and merchant agents built on Claude, are the base for a reference storefront implementation from one commerce company quoted in "Building commerce agents with Claude." That company said its implementation connects the blueprints to a merchant's store through Catalog, UCP and Shop Sign-in. With it, the company said, merchants can use Claude to build agents that help customers find products, check out and get answers about their orders.